To see their own open issues, a Claude Code user can type "List open issues assigned to me". For failed workflow runs the suggested wording is "Show me failed GitHub Actions runs", and for a pull request (PR) review it is "Review the latest PR on my project". Repository discovery has an example too: "Search for repositories about machine learning". All four are sample prompts offered for the GitHub plugin for Claude Code, to be tried after connecting a GitHub account.